It is late on a Wednesday, and a first-year banking analyst has been asked for a slide package to win a mandate, plus a document describing a client's business to prospective buyers. She needs both to be fit to hand to a client.

Building presentations is one of the capabilities that Rogo, a finance research platform powered by Claude, names on its Claude Marketplace listing. The listing says users can create pitch books, investment committee memos, CIMs (confidential information memorandums), valuation packs, industry overviews and other client-ready materials. Her two assignments both appear on that list: the package to win the mandate is a pitch book, and the document for buyers is a CIM. If her managing director later asks for a valuation pack or an industry overview, Rogo's listing covers those formats as well.